The `inference_geo` dimension tracks data residency controls in `/v1/organizations/usage_report/messages`, letting an organization verify how its requests are routed geographically. This query string produces a daily breakdown by geo and model:

```text
starting_at=2026-02-01T00:00:00Z&ending_at=2026-02-08T00:00:00Z&group_by[]=inference_geo&group_by[]=model&bucket_width=1d
```

Models released before February 2026 (prior to Claude Opus 4.6 and Claude Sonnet 4.6) report `"not_available"` here. The endpoint is part of Claude Platform's Usage and Cost API, a legacy API supported for Claude Console organizations.